Sitelas is a plugin listed in the Claude marketplace. Its listing describes it as a way to build, edit and publish real websites from the conversation, meaning that the work on the site is directed through the chat itself. The three activities it names cover the making of a site, later changes to it, and putting it online. The plugin's marketplace page is at claude.com/marketplace/plugins/sitelas.